**Q: My Zoom RTMS integration is acting up and I'm about to spend the afternoon in the logs. Is there a quick checklist I should run through first?**

Yes. The partner-built Zoom plugin in the GitHub repository anthropics/knowledge-work-plugins includes the RTMS 5-Minute Preflight Runbook, stored at `skills/rtms/RUNBOOK.md` inside the plugin directory (`partner-built/zoom-plugin`). It is meant to be used before deep debugging, and its purpose is to catch the highest-frequency RTMS issues quickly. The runbook describes RTMS as backend-first media ingestion, and its checks cover the architecture, lifecycle start events, product-specific IDs, webhook handling, connections and heartbeats, and media gating. It ends with quick probes and a short decision tree that maps symptoms to likely causes.